**My usual backup script follows symlinks and extracts straight into my project directory. Fine for a Managed Agents workspace too?**

Change both habits for this job. When you copy `/workspace` files out of a session on a self-hosted Claude Managed Agents server, use a tool that doesn't follow symbolic links. `tar` is one such tool. When you unpack the result, do it in an empty folder, not in a directory that already holds your project.

Take the files either from the running container or pod, or from the session's volume mounted read-only. Before you rely on the copy, confirm that it printed no error and that `tar -tf` lists the files you expect.